**Create a Message Batch on three platforms: what stays and what changes**

Create a Message Batch has example requests for the Claude API, Claude Platform on AWS and Google Cloud (Anthropic managed). All three use the model ID `claude-opus-5-5` and the header `anthropic-version: 2026-10-21`. They differ in three respects:

- **URL:** the hosts are `api.anthropic.com`, `aws-external-anthropic.$AWS_REGION.api.aws` and `claude.googleapis.com`.
- **Authentication:** the requests use an Anthropic API key, AWS SigV4 signing and a Google access token, respectively.
- **Workspace:** the Claude API example names none, AWS uses the `anthropic-workspace-id` header and Google Cloud puts it in the URL path.